**A token is already in my EKS pod. Can it authenticate to the Claude API?**

A developer inspecting an EKS pod may find a ready-made token whose `aud` is `sts.amazonaws.com` and want to reuse it for Claude API Workload Identity Federation. It should be left for AWS role assumption and AWS API calls. The Anthropic exchange calls for a second projected token, with the audience `https://api.anthropic.com`, at a dedicated mount path. The one to avoid is the token that IAM roles for service accounts (IRSA) injects, and its location is exposed as `AWS_WEB_IDENTITY_TOKEN_FILE`.